Sofia writes unit tests that must run offline, so she fakes every network reply. For the code path that removes a vault from the Claude API, she guessed an empty reply with no content, and she suspects her fake does not resemble the real thing.

Her suspicion is correct. That code path uses the beta Delete a Vault endpoint, `DELETE /v1/vaults/{vault_id}`, and a successful call comes back with HTTP status 200 and a JSON body. The body is a `BetaManagedAgentsDeletedVault` confirmation object, for example:

```json
{
  "id": "vlt_011CZkZDLs7fYzm1hXNPeRjv",
  "type": "vault_deleted",
  "vault_id": "vlt_011CZkZDLs7fYzm1hXNPeRjv"
}
```

Sofia replaces her empty fake with status 200 and this body. Her assertions check that `type` equals `"vault_deleted"` and that `vault_id` matches the ID the code asked to remove. She keeps `id` in the fixture but asserts nothing on it, as it is deprecated.